**Q: There's a `raw.parse()` inside an `async def` in our service. Upgrading the `anthropic` Python SDK to 1.x, how can I tell if it needs `await`?**

Look at the client, because the enclosing function alone does not settle it. Body reads on a `.with_raw_response` result are coroutines when the client is async. Two signs tell you so: the accessor hangs off `AsyncAnthropic` or another `Async*` platform client, or the `.with_raw_response...(...)` call itself is awaited.

```python
raw = await client.messages.with_raw_response.create(...)  # async client
message = await raw.parse()
```

If the client is synchronous, the result is an `APIResponse` and `raw.parse()` stays unawaited, even inside `async def`. Where an `await` is already applied to a body read, do not add a second one.